`startShareView` and `stopShareView` make up the legacy, canvas-based method of receiving a screen share in the Zoom Video SDK for Web. The app listens for the `active-share-change` event. When its `state` is `'Active'`, the app passes a canvas and the sharer's `userId` to `startShareView`; when it is `'Inactive'`, the app calls `stopShareView` with no arguments.

```javascript
const receiveCanvas = document.getElementById('share-view-canvas');

client.on('active-share-change', async (payload) => {
  const { state, userId } = payload;
  if (state === 'Active') {
    await stream.startShareView(receiveCanvas, userId);
  } else if (state === 'Inactive') {
    await stream.stopShareView();
  }
});
```